**Q: I uploaded our team's plugin to our organization's library on claude.ai, so Claude Tag should be using it in Slack now. It isn't. Why?**

Putting a plugin in the library makes it available to Claude, but it doesn't activate it. It takes effect only where it has been added in Claude Tag: for all of Slack on the **Skills and plugins** tab, on a bundle, on one workspace or channel, along with a connector, or through a channel member's confirmed request. New threads then pick it up.

On sourcing, Anthropic provides plugins for common tools and processes, and your organization can add its own from a skills repository. Packaging skills as a plugin is how you give Claude organization-wide skills.